Support tickets at a note-taking app share a theme. People used their Claude account to sign in on the app's website, then opened Claude and couldn't find their notes there. They assumed that signing in had hooked everything up.

Signing in with Claude, which is in beta, doesn't work that way: signing in to a product doesn't add its connector to Claude. To help people add it, the developer puts a **Connect to Claude** button on the page that follows sign-in and links it to the connector's listing URL:

```text
https://claude.ai/directory/connectors/SLUG
```

`SLUG` is a placeholder that the developer replaces with the slug of the app's own listing. The button serves people who start at the app's site. Those who start by adding the connector in Claude follow a different path, where a dialog box can offer **Continue with Claude** once Anthropic has turned it on for the listing.